`Error: Workspace not trusted` is how `claude ultrareview` (ultrareview is a Claude Code research preview) exits in a CI job whose checkout hasn't been trusted. Granting trust lets git and Claude Code run programs named in the folder's git configuration and project settings, so grant it only for code you trust. From Claude Code v2.1.309, a flag gives that trust for a single run with no prompt. The flag accepts no value, so any PR number or base branch precedes it, as in `claude ultrareview 1234 --trust-workspace`. The flag is `--trust-workspace`.